**Where GitHub data goes when Claude Desktop runs on third-party inference**

An organization that wants Claude to read its issues or pull requests has two data paths to understand. Calls to GitHub come from the user's device, so Anthropic's infrastructure handles no GitHub tokens and no GitHub data. The content Claude retrieves then becomes conversation text, which goes to whichever inference provider the organization uses. This holds for Claude Desktop on third-party inference (3P) with either of its two GitHub options, the remote connector and the local connector. Both are built on GitHub's open-source github-mcp-server, which covers repositories, issues, pull requests and more.